Claude for PowerPoint on Mac has an operating system requirement in addition to needing PowerPoint version 16.46 or later: it needs macOS 13.3 or later. If your Mac runs an earlier version of macOS, use the Claude add-in through PowerPoint on the web instead, opened in a current browser.